Two developers at a craft brewery's inventory software vendor are listing which pieces of their Claude organization could be defined in scripts. One of them assumes a single key will cover the whole list.

The Admin API on Claude Platform reaches five groups of resources:

* Organization members and their roles
* Organization invites
* Workspaces and their members
* API keys
* Service accounts, federation issuers, and federation rules

The last group is where the single-key plan breaks. Endpoints for service accounts, federation issuers, and federation rules take one credential only: an access token with the `org:admin` scope, sent in the `authorization: Bearer` header. A Console Admin API key is not accepted there, and neither is a personal key or service account key. The pair should also plan for a token when inviting members, because a Claude Console organization requires one by default for sensitive actions of that kind.